**Q: PR Steward commented that it hit the spending limit on a Renovate PR, and it seems to have spent slightly more than the limit. Is it finished with that PR for good?**

It isn't. When a listed bot's pull request reaches its spending limit, Claude Code's PR Steward stops on that pull request and posts a comment saying so. A person with write access can start it again, and it then has the full limit available.

The overshoot is expected, since spend can pass the limit before PR Steward stops. The limit is $10 for each pull request from a listed bot unless `max_usd_per_pr`, under `steward:` in `.claude/skills/steward/SKILL.md`, sets another number from 5 to 50.